Per-message effort and top-level effort behave differently toward the Claude API prompt cache. Appending per-message effort to a conversation keeps cached tools, system prompt and messages. Changing the top-level effort, which is set on the request itself, can cause a miss on cached messages whichever model is in use. Adding guidance to the latest user message is cache-safe too: tools, system prompt and messages all stay cached.